The same Ruby call can be a simple addition in one place and a handover of responsibility in another. While stepping the Claude API's beta tool runner with `next_message`, a follow-up supplied between steps joins the conversation and the runner keeps managing history. From within an `each_streaming` or `each_message` block, that call makes the developer's code responsible for the history instead, and assigning a new value to `runner.params[:messages]` in such a block has the same result. The method in question is `feed_messages`.